A support operations manager at an online furniture shop sees that several tasks failed when her agents were first measured. On one, she suspects the test expected the wrong answer. She wonders who gets to change it.

The baseline step of Anthropic's single-agent-loop-kit tells Claude to read every failing task and decide whether the app failed or the eval is wrong. Eval bugs get fixed right away, because changing the eval later makes earlier numbers useless. The step draws a line between two cases. A bug in a check is Claude's to fix. An expected outcome is not: if Claude thinks one is wrong, it lists it at the check-in after the baseline, along with what the system did instead, and the manager decides. Otherwise the eval drifts toward whatever the system does today, bugs included.